The variant manifest built by the design-space-explore skill in Anthropic's Claude for Manufacturing plugin has one row per CAD variant, whether generated or not. Each row carries these fields:

- `variant_id`, stable and traceable to its parameter set
- `parameter_values`, one entry per parameter in `parameters_varied`
- `status`, one of `generated`, `regeneration_failed`, `skipped`, `hand_authored`
- `properties`, whatever the model could compute
- `source_ref`, which lets every downstream score be traced back to the run